**Q: Is the dollar figure for a measured Claude API latency search a total for the experiment, or a cap on what each task may cost? My notes just say "budget".**

Your notes need two figures, because those are separate amounts. A measured latency search weighs many speed changes against each other on an eval. Its *budget for measuring*, set in dollars and time, pays for running those comparisons. Its *cost limit per task* says how much one task of the workload may cost, and it is needed because some speed levers are paid. Approving the first amount does not set the second. Someone who signs off on an afternoon of eval runs and a sum of money has funded the measuring and has said nothing yet about the acceptable cost per task, so that limit has to be decided on its own.